**`rbac_groups().members()` in the Anthropic Rust SDK**

`client.beta().organization().rbac_groups().members()` manages who belongs to an RBAC (role-based access control) group in the Anthropic Rust SDK. This beta resource has three methods. `list(MemberListParams)` calls `GET /v1/organizations/rbac_groups/{rbac_group_id}/members` and returns `Page<BetaRbacGroupMember>`. `add(MemberAddParams)` calls `POST /v1/organizations/rbac_groups/{rbac_group_id}/members` and returns `BetaRbacGroupMember`. `remove(MemberRemoveParams)` calls `DELETE /v1/organizations/rbac_groups/{rbac_group_id}/members/{user_id}` and returns `BetaDeletedRbacGroupMember`.

```rust
// params: MemberAddParams
let member = client
    .beta()
    .organization()
    .rbac_groups()
    .members()
    .add(params)
    .await; // BetaRbacGroupMember
```